Candidate pricing for Claude models uses cost per completed task on the application's own traffic, and the candidates include the larger model at reduced effort. Per-token price lists do not predict the ranking. On one Anthropic coding subset, a model with twice the token prices of the tier below, run at `low` effort, matched that lower model at default effort for about 7% more per solved task. On the same subset, the model one tier below Claude Fable 5.1, at its default effort, matched Claude Fable 5.1 for a fraction of the cost, because both largely saturate it.